Whether a service requires a key or password decides how Claude gets access to it in Claude Tag. When it does, add a credential; the requests that the credential matches go without any further host rule. When the service is credential-free, as a status API might be, the right tool is a domain entry, an allow or block rule in a Claude Tag Bundle. Stopping requests to a host and auditing a Bundle's allowed and blocked hosts also rely on domain entries. They are available through the beta Claude Tag API, limited to Claude Enterprise organizations.